# Design note: planning GitHub access for a Claude Tag rollout

**Scope.** Only teams that will give Claude code work need GitHub access in Claude Tag. That covers branches, pull requests, review and CI follow-up. Teams with none of these tasks are outside this plan.

**Git host.** The plan assumes GitHub, where Claude Tag connects through an installed app, the Claude GitHub App. Any team on GitLab needs a separate setup, since GitLab access is based on a service-account token and not on an installed app.

**Connection.** The link lives at **Organization settings > Git providers** (`claude.ai/admin-settings/source-control`). Claude Tag and Claude Code share this page, and one connection serves both. Before the app is installed, an admin can also get there from Claude Tag admin settings by opening the **Claude's connectors** tab under **Claude's access**, clicking **Add** and selecting **GitHub**.

**Repository layout.** Claude Tag admin settings offer every repository the app's installations reach on three kinds of page: the GitHub page, a bundle's page, and a workspace's or channel's page. Bundling is therefore a choice, not a prerequisite. We will use a bundle where several places need an identical set, and per-place picks elsewhere.

**Assignment procedure.** In **Organization settings > Claude Tag**, open **GitHub** on the **Claude's connectors** tab under **Claude's access**. Under **Assign access**, the **Slack** row covers all workspaces and channels, while other rows target one workspace or channel; **Add place** creates a missing row. In the row's **Access** column, **Select access** opens a picker for individual repositories or, under **Bundles**, a bundle. Finish with **Save changes**.